The API credit option in Claude Code is an offer shown to Pro, Max, and Ultra subscribers to continue working through API credits. Accepting it means usage is billed at standard API rates, which are distinct from Pro, Max, and Ultra plan pricing. If auto-reload is enabled in the user's Claude Console account, more credits are added automatically when the balance runs low. Declining the option and letting the usage period reset keeps spending strictly within the plan allocation.